**I let Claude Science run code on my Mac, so I figured it now has the whole machine, all the RAM and all my files. Does it?**

No. On a Mac or Windows PC, Claude Science runs code by default in a virtual machine to help protect your computer. The virtual machine is separate from your other software and from files you haven't added.

Its resources are capped too. Unless you raise the limits, it can use up to 4 processor cores and 4 GB of memory. The memory default goes up to 8 GB if your computer has more than 16 GB, so a machine with exactly 16 GB stays at 4 GB. On Intel Macs and Windows on Arm PCs, the default is always 4 GB.